A knowledge manager at an architecture practice, Olu, wants to learn which chat projects in Claude were busy yesterday and who was working in them. He has already split his plugin report by product and assumes he can do the same here.

In the Claude organization Analytics API, `AnalyticsProjectActivity` holds per-project activity data for a given day. Per-project activity comes from this endpoint, with cursor-based pagination:

```
GET /v1/organizations/analytics/apps/chat/projects
```

Olu's assumption fails on the grouping. `AnalyticsProjectGroupBy`, the dimension for grouping chat project activity, has only two values, `"rbac_group_id"` and `"user_id"`. The `"product"` value offered for plugin and skill activity is not among them. To see who worked in each project he groups by `"user_id"`, and to compare groups he uses `"rbac_group_id"`.